A local or private service can take in webhooks from providers like Stripe, GitHub, Twilio, Slack or Shopify while staying unexposed to the public internet. The inbound webhooks are received, verified and then delivered to that service. In the Claude marketplace, the Ngrok Agent Skills plugin handles this case with the skill named receive-webhooks.